**An archived service account's role cannot be changed**

Once a service account is archived, the Claude API refuses attempts to give it a new role in a workspace. A script that loops over service accounts to set a new `workspace_role` will therefore see its requests for the archived ones rejected. This rule belongs to Update Service Account Workspace Member, which has a separate restriction for workspaces: an archived workspace returns HTTP 400.